The Workspaces page in the Claude Console (platform.claude.com/settings/workspaces) shows which Workspaces have data retention on in a Claude API organization that uses zero data retention. Click the menu button to the right of the Workspace being checked and select "Data retention." The Console then indicates whether that Workspace is using "Zero data retention" or "30 day retention."